**When users wait minutes for an agent that is busy with a tool**

Users who send a question during a long-running tool call may get no answer until the tool returns, which can take minutes. Claude Managed Agents, a beta product used with the `managed-agents-2026-04-01` header, offers a way around that silence. The agent can issue its tool calls from brief scripts of its own writing, and it stays able to work and reply in the meantime. This capability is called async tools.